The term "beta header" on the Claude API refers to a header that grants access to experimental features and new model capabilities before they join the standard API. Self-hosted workers for Claude Managed Agents are a concrete case. The prebuilt workers, which claim and run sessions in sandboxes that you host, are in beta, and the header that they require is this one:

```
managed-agents-2026-04-01
```